Three AWS-related names keep turning up while a solo developer plans a tool that drafts replies to restaurant reviews. She assumes that only one of them lets her send Claude a prompt and read back its answer, and she has spent an evening trying to work out which.

All three do. The Claude Messages API, Anthropic's interface for prompting a model directly, reaches AWS through three separately listed offerings:

- Amazon Bedrock
- Amazon Bedrock (bedrock-runtime)
- Claude Platform on AWS

On each one, the Messages API has the status "Available" for all models, and it is stable. Amazon Bedrock and Amazon Bedrock (bedrock-runtime) count as two distinct entries despite their similar names. For her review-reply tool, support for the Messages API does not rule out any of the three, so she can choose among them on other grounds.